No event announces that someone relabeled a Cowork or Claude Code session on their machine: the Activity Feed skips tag changes on local sessions. The new value isn't immediately readable either, because the Claude Compliance API reports the tags sent with the session's most recent retained Claude API call. Eligible Claude Enterprise organizations pick up the change after the next call by polling the list in overlapping windows with `updated_at.gte`.